**Giving my Claude Code mod to two friends**

*I wrote a little mod that shows the git branch above the prompt, and a couple of friends want it. Do I really need to set up a marketplace just for that?*

No. When only a few people need a Claude Code mod, you can skip the marketplace. A mod is a plugin, so send them the plugin's directory, or compress it and send a `.zip`. A marketplace of your own is the option for a larger group such as a team. Before you hand anything over, run `claude plugin validate` on the mod's directory. That check fails when the manifest's `name` is reserved for Anthropic's own plugins, such as one starting with `claude-`.